A regional manager for a solar installer cares about two things in her reps' days: where they plan to drive and the record of their stops. Her team uses Badger Maps, a field sales platform, and she wonders which of its tools for Claude relate to those two things.

The Badger Maps (Standard) listing in the Claude marketplace names four route tools:

- `create_route`
- `get_route`
- `list_routes`
- `update_route`

It also names three check-in tools:

- `create_checkin`
- `get_checkins`
- `update_checkin`

Both groups have a create tool, a get tool and an update tool, and the route group adds `list_routes`. The spelling differs slightly between them: `get_route` is singular, while `get_checkins` is plural. Together these seven make up a third of the 21 tools that Badger Maps (Standard) lists for Claude.